**AWS account ID** is a field in the Claude Console's **Connect storage** dialog, which you use to connect your own bucket for Enterprise Frontier Safeguards (EFS, beta) on Claude Platform on AWS. The dialog fills it in with the ID of the AWS account where you signed up. Leave it alone to create the bucket in that account, or replace it with another ID to create the bucket in a different AWS account. In both cases, no workspace can use the bucket until **Test setup** passes.